Each family-tree search in a genealogy app is sold at a flat price, so its developer wants long record hunts to wind down near a set token count. He also hopes that the same setting will guarantee a cutoff.

On the Messages API, the pacing half is a task budget (beta, select models such as Claude Opus 5.6, header `task-budgets-2026-03-13`). It is a token allowance for the full agentic loop, and it lives in `task_budget`, nested under `output_config`. In Python:

```python
output_config={
    "task_budget": {"type": "tokens", "total": 64000},
}
```

The cutoff half is not covered. `output_config.task_budget` is advisory: the API does not stop Claude at that number, and Claude Opus 5.6 may run past it to finish an action that would be disruptive to interrupt. The enforced limit is `max_tokens`, which caps each individual request and truncates the response with `stop_reason: "max_tokens"`. He sets both values.